**Q: We exported some `claude_code.safety_event` records from Claude Code over OpenTelemetry. Some say `"managed_policy"` and others `"permission_rule"`. Aren't those the same thing?**

They differ in where the rule came from. A `category` of `"managed_policy"` means a deny or ask rule from managed settings was involved. `"permission_rule"` means a deny or ask permission rule defined outside managed settings. For both, `rule_source` holds the detail. A managed-settings deny rule refusing a Bash command produced attributes including these:

```json
{
  "event.name": "safety_event",
  "category": "managed_policy",
  "decision": "reject",
  "rule_source": "policySettings",
  "tool_name": "Bash"
}
```

These categories describe events from Claude Code v2.1.307 through v2.1.311. Versions from v2.1.312 on don't send `claude_code.safety_event`, and no setting turns it on, so use the `tool_decision` event for refused tool calls.